`cma-api.md` is a reference file inside the launch-your-agent skill, published in the GitHub repository anthropics/launch-your-agent. It collects command shapes for the API of Claude Managed Agents (CMA). Its content was drawn from platform.claude.com/docs/en/managed-agents/* as read on 2026-06-14, then refreshed against the live docs on 2026-09-21. The file warns that the shapes added during that refresh came from the docs and had not been run yet. When a call fails on a field name, the file's rule is that the live docs win: check them, adapt the call, and retry once.